The dedicated 1M rate limits were rate limits on the Claude API specific to the 1M token context window. Anthropic removed them on March 13, 2026 for all supported models. Since that change, an account's standard limits apply across every context length, with no separate set of limits for long-context requests.